**Do I need a separate validation step for my external key?**

*A teammate says to validate the encryption key before attaching it to a workspace. Another says attaching does the check. Who's right?*

Either can be, depending on the platform that your Anthropic Terraform provider block uses. Where the key lives doesn't decide it.

On the Claude API, validation is separate. Apply the `anthropic_external_key` resource on its own, validate the key, and then set `external_key_id` on the `anthropic_workspace`.

On Claude Platform on AWS, declare the `anthropic_external_key` resource and set `external_key_id` on an `anthropic_workspace`. There, attaching checks the key.

On both platforms, grant Anthropic access to the key first, and note that an attached key can't be detached or replaced.